**The lawyers I'm building for won't trust a summary they can't trace back. How do I get Claude's legal summaries to show where each point comes from?**

Ask for citations in the prompt. Claude can be prompted to attach accurate citations to all of the legal points that a summary references. With those in place, legal professionals can more easily review the summary and verify the information in it.

Your lawyers' instinct is well founded: in legal summaries, proper attribution and citation are crucial both for credibility and for compliance with legal standards. Needing precise citations is one of the key indicators that an LLM such as Claude suits a legal summarization project.